The ppt-template-creator skill in Anthropic's anthropics/financial-services repository generates a skill as a folder named `[company]-ppt-template/`, where the bracketed part is filled in with the company's name. The folder holds two files: `SKILL.md` with the complete instructions, and `assets/template.pptx`, the PowerPoint template itself. All instructions must be embedded in that `SKILL.md`, so it needs no reference to the meta skill that wrote it.

```
[company]-ppt-template/
├── SKILL.md
└── assets/
    └── template.pptx
```